**Implementing `navigate` first. Where's the address in the call, and which tab fields go back?**

In Claude's browser use toolset (`browser_toolset_20260801`), the address arrives as `url` inside the `tool_use` block's `input`, for example `{"url": "https://example.com/docs"}`. Load that page in your browser, then report the loaded tab in a block of type `browser_state` inside the `tool_result` content:

```json
{
  "type": "browser_state",
  "tabs": [
    {
      "tab_id": "tab-1",
      "title": "Documentation",
      "url": "https://example.com/docs",
      "active": true
    }
  ]
}
```

The `tabs` value is an array. This entry has four fields: `tab_id`, `title`, `url`, and `active`. The surrounding `tool_result` also needs the call's `tool_use_id` and `"toolset_name": "browser"`.